**Q: Just checking: under Anthropic's clinical-trial-protocol skill, participant-level data goes in the appendices?**

Yes. Section 9.4.8 of a protocol drafted with the clinical-trial-protocol skill, from Anthropic's life-sciences repository, has all individual participant data listed in appendices. The listings cover demographics, adverse events (AEs), concomitant medications, laboratory data, efficacy endpoints and protocol deviations. Within adverse events, there are separate listings for serious adverse events (SAEs), AEs leading to discontinuation, and deaths, which come with narratives.

Listings are sorted by treatment group, then subject ID, then visit or date. The skill gives them three purposes: supporting the summary tables and analyses, being available for regulatory inspection, and enabling identification of individual participant patterns.